The `/semester-handoff` skill in the legal-clinic plugin of Anthropic's claude-for-legal repository does not close cases, since handoff is meant for cases transitioning to the next cohort. A case that closes at semester end should get a final internal status memo for the file and be marked closed in the handoff document. The memo comes from:

```
/legal-clinic:status internal
```

The status skill supports three audiences: `client | internal | court`.